**`expectedResource` (TypeScript) and `validate_token_resource` (Python)**

`expectedResource` in the Model Context Protocol (MCP) TypeScript SDK and `validate_token_resource` in the MCP Python SDK turn on one comparison: the SDK checks the `resource` value returned by your verifier against the server's URL. The verifier is the code you write to validate the access token. Neither setting makes the SDK inspect the token's audience. The verifier has to check `aud` itself, and do so before it returns `resource`.